**Keeping an MDM profile while the console's configuration applies**

An organization can leave an MDM (mobile device management) profile on a device and still have Claude Desktop on third-party (3P) follow the settings in the Enterprise Admin Console. In this arrangement the console's configuration governs the app, apart from certain keys that Claude Desktop reads solely from the profile. It is the outcome when every key in the profile belongs to the group called app-behavior keys.